**Post-incident review (illustrative): an archived schedule fired after a rollback**

*What happened.* An operator rolled back self-hosted Claude Managed Agents on Kubernetes by restoring a database backup taken on release 0.20.0. Two days after that backup, a colleague had archived a scheduled deployment that sent a nightly report. Once the restored server was running, the report went out again. A dynamic workflow run that had been open during the backup also resumed and repeated steps that it had already performed.

*Cause.* The archive action existed only in the database that was replaced. Scheduled deployments follow the schedules held in the backup, so archiving, pausing, or editing one afterward has no effect on the restored data. The server also resumes every dynamic workflow run that was open at backup time. The operator had skipped the step that stops schedules and workflows. Skipping it is correct only for backups from releases earlier than 0.20.0. From 0.20.0 on, a backup can hold work that restarts as soon as a server does.

*What should have happened.* After the database swap and before any server started, the operator should have connected to `<database>` (the deployment's database) as `<role>` (the role named in its connection string) and paused every deployment that was neither archived nor already paused:

```sql
UPDATE deployments SET paused = TRUE, next_run_at = NULL
  WHERE archived_at IS NULL AND NOT paused RETURNING id;
```

The output lists the IDs that the statement paused, and it should have been saved. Next, with the servers still down, the operator should have listed workflow runs with `cma-server sched` and ended any that must not continue. The documentation in the new release's archive gives the instructions for listing and ending runs.

*Action item.* The team's restore checklist now records the backup's release version before anyone starts a server.